Midway through a conversation about her experiments, a microbiology lecturer notices that Claude has changed to a different model. On another day it pauses. She wants to know what caused this and what to expect.

In Claude Science (beta), a switch of models or a pause during a conversation can follow a flagged message. The Claude Help Center describes which kinds of requests can be flagged and what happens afterward, with a separate article for each model family. All three are titled "Why Claude switched models in your conversation with" followed by the family:

* Opus models: https://support.claude.com/en/articles/16049681
* Sonnet models: https://support.claude.com/en/articles/17161993
* Fable models: https://support.claude.com/en/articles/15363606

She reads the article for the family of the model that she was using.